A gateway that accepts the same requests as the Claude API with one long-lived credential can be attached to a self-hosted Claude Managed Agents server by putting its address in `ANTHROPIC_BASE_URL` and keeping the default `anthropic` provider. Such a gateway might still refuse the field or header for server-side fallback. When that rejection is what makes all turns fail, edit the server's settings file so that `inference.model_fallback` is `false`.